**If I hand something off to a subagent in Claude Code, won't all of its work get dumped into my conversation anyway? I assumed it would clutter things up just as much.**

No, avoiding that clutter is the point of the feature. A Claude Code subagent is an isolated assistant that handles a delegated task in its own context window, separate from the one your main conversation uses. It returns just the information you need from the task. Because the work stays on the subagent's side and only a focused summary comes back, your main context window stays clean and the conversation stays focused on what you were doing.